**Q: I thought only admin-managed settings could make Claude Code skip its startup connectivity check for gateway logins. My laptop isn't managed. Am I stuck with the check?**

That was the case before v2.1.295, but not since. On a machine with no managed settings, Claude Code skips the first-run connectivity check when your own `~/.claude/settings.json` names a gateway with `forceLoginMethod` and `forceLoginGatewayUrl`.

The check in question tests `api.anthropic.com` and `platform.claude.com` before the sign-in step, and it exits with `Unable to connect to Anthropic services` if either host fails. Before v2.1.295, Claude Code ran it even when your personal settings named a gateway. If you have both keys in place and still see the check run, confirm that you're on v2.1.295 or later.